A token minted by Workload Identity Federation may do less than its service account's role suggests. Take an account with the `admin` role targeted by a `workspace:developer` rule: the token has Claude API access in that rule's workspace only. Claude Platform computes effective permissions as the intersection of two settings. One is the account's `organization_role` (`developer` or `admin`), which limits the scopes a rule can grant, and the other is the rule's `oauth_scope`, which caps the token.